# Environment variables touched by Claude Code 2.1.290

Claude Code reads several environment variables, and both their effect and the places allowed to set them can change between versions. The release of October 5, 2026 (2.1.290) affected five of them.

| Variable | What 2.1.290 did |
|---|---|
| `CLAUDE_CODE_WEB_SEARCH_REFILLS_PER_HOUR` | Made it the control for how fast the interactive session's WebSearch budget refills; 0 turns it off |
| `CLAUDE_CODE_DISABLE_NONESSENTIAL_TRAFFIC` | Extended it to skip the startup connection warm-up too |
| `CLAUDE_CODE_DISABLE_ATTACHMENTS` | Stopped a repository's settings files from setting it |
| `GH_HOST`, `GH_REPO` | Refused a host other than github.com for the built-in `gh api` in cloud sessions |

The WebSearch variable came with a new budget model. An interactive session previously stopped searching after 200 calls, and the release replaced that ending with a refill of 100 calls per hour. A slower rate can be set in the shell:

```bash
export CLAUDE_CODE_WEB_SEARCH_REFILLS_PER_HOUR=50
```

For `CLAUDE_CODE_DISABLE_ATTACHMENTS`, the two files that lost the ability are a repository's `.claude/settings.json` and `.claude/settings.local.json`. It remains settable from the shell, from user settings and from managed settings.

The GitHub variables matter here only in cloud sessions. To reach another host with the built-in `gh api`, use the `--hostname` option or a full URL. Requests that go to hosts other than github.com are noted on stderr.